A newly hired underwriter learns that her firm may adopt automated tools and asks which parts of her work such software actually takes on. In Inscribe's AI Risk Agents, as Anthropic's case study describes them, Claude handles three risk management tasks. For fraud detection, it analyzes patterns and anomalies in application data to flag potential fraud quickly and accurately. For document verification, it authenticates financial documents, which reduces manual review time. For risk analysis, it summarizes complex financial data and provides nuanced risk assessments, enabling faster decisions. Inscribe offers these agents to banks and fintechs as a way to automate key parts of their risk management processes.